A climbing gym's membership bot has a tool that freezes an account for a month. It can fail in two places: the developer's own check finds no such member, or an older billing function throws an ordinary exception. The developer wants Claude told about both failures and wonders whether every exception needs rewrapping.

In the Anthropic TypeScript SDK, a tool's `run` function (the code that executes the tool under the beta `toolRunner()` method) can throw either kind of error. `ToolError` is the class meant for reporting a failure to the model. A plain `Error` gets through as well, with its message converted to a text content block.

```typescript
import { ToolError } from "@anthropic-ai/sdk/resources/beta/messages";

// inside run, where input is the tool's input
throw new ToolError(`No member found: ${input.memberId}`);
```

`ToolError` takes only a string or text blocks, since the Claude API rejects an error result with any other content.